To see what Claude does with nothing but a set of written instructions to guide it, two steps come before the first message is sent. Open a new chat, and, if memory is turned on, switch it off for that single chat. The order matters: memory goes off first, then the message is sent. This setup is how a skill, the written instructions Claude opens for a matching job, gets tested.